**Q: The Claude API response asked for two files at once, and one doesn't exist. How do I reply to both?**

Each request in the response is a `tool_use` block. Answer every one with a `tool_result` block whose `tool_use_id` is that block's `id`, and send all of the turn's results in one user message. For the failed call, put the error text in `content` and add `"is_error": True`. In Python, `found` and `missing` below are the two `tool_use` blocks, `file_text` is the content you read, and `path` is the missing file's path:

```python
tool_results = [
    {"type": "tool_result", "tool_use_id": found.id, "content": file_text},
    {
        "type": "tool_result",
        "tool_use_id": missing.id,
        "content": f"File not found: {path}",
        "is_error": True,
    },
]
messages.append({"role": "user", "content": tool_results})
```